Over several months, Ingrid tuned her own Claude Code cloud environment, and colleagues now want it. She is an Owner on an Enterprise plan and was about to rebuild it from scratch for the organization, then move her scheduled tasks across.

Sharing the personal environment saves that work. On Team and Enterprise plans, an Owner opens one of their own environments for editing in the environment selector and shares it from the **Who can use it** row. Any personal environment qualifies except **Default**.

The environment keeps its ID, so Ingrid's sessions and scheduled tasks that already use it aren't affected. Every member of the organization can then see it and start sessions in it. Since members' sessions read a shared environment's variables, Ingrid first checks that none of them holds a secret.